**Q: I've been working with Zoom's Reports API for billing reconciliation. How long does it hold on to meeting and participant records?**

The two kinds of data have different retention periods. According to the Minutes Calculation for Billing guide in the partner-built Zoom plugin, the Zoom Reports API retains meeting data for 12 months but participant data for only 1 month.

By those figures, a meeting from six months ago still falls within the 12-month window for meeting data, while its participant data is past the 1-month window. The guide lists these periods in a data retention table that also gives 30 days for the Video SDK Session Quality API.